**Q: I'm new to Claude Desktop at work (third-party deployment). How do I get a proper report with sources, and is it heavy on usage?**

Use Research, in the + menu of the Claude tab. Claude Desktop v20.24353.0 (2027-01-05) added it for third-party (3P) deployments, and with it Claude writes a report with sources. Research depends on having something to search: it's offered where web search or a remote connector is available.

On usage, yes, it can be heavy. A single report can take dozens of model requests, and those requests count toward your organization's token limit.